**Q: Where does the "graded thesis" in Deal Desk come from? Is something scoring the agent's work?**

Yes, a grader scores it. The Deal Desk starter README, from Anthropic's Claude Managed Agents workshop, explains that you send a `user.define_outcome` event to the session, and that event declares what "done" looks like. The grader then emits `agent.outcome_evaluated` events, and the Deal Desk UI renders them as the graded investment thesis. You send the outcome definition with `client.beta.sessions.events.send()` from the same route that handles chat messages, `app/api/steer/[id]/route.ts` (TODO 3). The companies and financials in the workshop are all fictitious.